An engineer building a note-taking tool for a consulting team needs to know the moment a Zoom meeting's live stream is available and where to connect. Zoom signals this with the `meeting.rtms_started` webhook event, sent when the RTMS stream is ready for a meeting. The Zoom plugin's RTMS webhooks reference, in Anthropic's knowledge-work-plugins repository, gives its shape:

```json
{
  "event": "meeting.rtms_started",
  "payload": {
    "account_id": "account_id",
    "object": {
      "meeting_id": "meeting_id",
      "meeting_uuid": "meeting_uuid",
      "host_id": "host_user_id",
      "rtms_stream_id": "stream_id",
      "server_urls": "wss://rtms-sjc1.zoom.us/...",
      "signature": "auth_signature"
    }
  }
}
```

The `account_id` sits directly under `payload`, and the other six fields are nested in `object`. The engineer reads `server_urls`, a `wss://` address, to find the WebSocket signaling server, and `rtms_stream_id` to identify the stream.